**Why the limit cannot be put back**

Hannah runs operations for a small data team. Her plan for a large overnight job is to switch the agent's spending limit off during the heavy phase and switch it on again in the morning.

That plan does not work in Claude Managed Agents (beta `managed-agents-2026-04-01`). The limit is a session budget, an enforced cap on a single session's list cost, and it can be attached only when the session is created with `sessions.create`. For the same reason, removal is permanent. After `client.beta.sessions.update(session.id, budget=None, betas=["managed-agents-2026-04-01"])` in the Python SDK, the session has no budget and cannot gain one.

Hannah should keep the budget and raise its `max_list_cost` through `sessions.update` for the heavy phase. She can lower it again later, provided the new figure stays above the list cost that the session has already consumed.